**Q: The Claude Code extension for VS Code now suggests what I should type next. How do I accept one, and how do I switch the feature off if it bugs me?**

Those are prompt suggestions, which Claude Code 2.1.325 (November 13, 2026) added to the VS Code extension wherever the terminal shows them. Press Tab to accept the suggested next prompt. To turn them off, set `promptSuggestionEnabled: false` in Claude Code's settings.json. Note that the key goes in Claude Code's own settings.json file, which is the location the release named for it.